An operations lead at a private equity firm is deciding whether a single plugin could serve his deal team, his portfolio team and his fund accountants. Before adding anything, he wants to know exactly what comes in the package.

The Valuation Reviewer plugin in the Claude marketplace lists five items under "What's included." Four are skills. The `ic-memo` skill drafts investment committee memos, `portfolio-monitoring` tracks portfolio company performance against plan, `returns-analysis` builds IRR/MOIC (internal rate of return and multiple on invested capital) sensitivity tables, and `xlsx-author` writes a .xlsx file to disk. The fifth item is a component named `valuation-reviewer`, which ingests general partner valuation packages for a fund, runs them through the valuation template, and stages limited partner reporting. He can match each team's work to one of these names.